In a text adventure game, a refused turn is resent to a second Claude model, and the story carries on there. The developer sees the retry's `usage` report many cache reads and few cache writes. She worries that the new model never stored the story, and she drafts an extra request just to warm its cache.

That extra request is unnecessary. Her retries use fallback credit, a Claude Platform beta enabled with the header `fallback-credit-2026-07-01`, which bills previously cached tokens at the fallback model's cache read price after a refusal. The credit lowers `cache_creation_input_tokens` and raises `cache_read_input_tokens` by an equal amount, but only the bill changes. The fallback model's cache is still written during the retry. The player's next turn on that same model can therefore read the story from cache, even though the retry's usage showed those tokens as reads.